Five steps separate a public study in NCBI GEO/SRA from a running nf-core pipeline. The study's information is fetched, its sample groups are reviewed, the FASTQ files are downloaded, a samplesheet is generated, and finally the pipeline is run. This is the order followed by the GEO/SRA data acquisition guide that ships with the nextflow-development skill in Anthropic's bio-research plugin.